A backend developer wants to test text agents on the airline tasks of tau2-bench, Sierra's benchmark for agentic tool use. She cannot see why a run with no voice work crashes on Python 3.13 over an audio module.

The answer lies in how tau2 loads its code, as laid out in the τ-bench setup guide of Anthropic's "Picking the Right Model" workshop. The module `tau2.voice.utils.audio_preprocessing` imports `audioop` unconditionally, and the base import chain pulls that module in:

`tau2.cli` → `runner` → `evaluator` → `agent.base.streaming` → `voice.utils.audio_preprocessing`

Because the chain starts at the command-line entry point, every `tau2 run` reaches the `audioop` import. Python 3.13 dropped `audioop` from the standard library, so the result is `ModuleNotFoundError: No module named 'audioop'`. Running `pip install audioop-lts` installs the backport and ends the crash; Python 3.12 does not need it.